An escape-room company uses Claude to give stuck players hints, and some eval cases show hints that spoil the puzzle. The developer wants a suggested fix backed by evidence, not an opinion that the prompt "could be clearer".

The analyzer subagent in eval hill-climbing delivers that. It scans the train-split scores to decide which transcripts are worth opening, and its reading method is free: sorting by the target metric, comparing low scorers with high scorers, correlating one metric with another, or spotting cases stuck flat across rounds. What it returns is a proposed change and a short rationale that cites the specific traces motivating it. The rationale is saved to `vN/change.md`. For the hint app, that file would name the traces where answers slipped out. The change itself should describe the spoiling behavior, not quote phrases from train cases.